**Shorter replies came with the cheaper setting**

To cut token use in a museum audio-tour script writer running on `claude-fable-5-2` through the Claude API, a developer lowered the effort level. She had taken it for a control over Claude's reasoning alone and was surprised to find the change reaching the rest of the output.

Effort and thinking are two separate things on Claude Platform. Thinking is the work Claude does before it answers. Effort sets how many tokens Claude spends on the whole response, and how often and how deeply Claude thinks is one part of that spend. A change in effort therefore covers the reasoning and the tour script together, so she should review the finished scripts at each level she tries and not just the thinking.